A sales lead at a workflow-automation vendor is screening new accounts. She would like all of them to pay Anthropic directly for Claude, with no API keys pasted into her product, and she wonders whether anyone must be turned away.

The feature she has in mind is linked billing, in which a customer links its Claude Console organization to the vendor's app using OAuth. During the beta, customers with HIPAA, FERPA, or CMEK requirements can't link, and a platform should not link customers who need that coverage.

The reason is where the work happens. Linked requests run in the platform's organization, and only the billing goes to the customer, so the customer's own agreements and settings don't apply. Her onboarding checklist should ask about HIPAA, FERPA, and CMEK before an account is offered the link button.